**How to run a manual tool use loop on the Claude Messages API (Python)**

When Claude wants a tool to run, the response ends with `stop_reason` equal to `tool_use`. A manual loop is code of your own that runs the requested tools and reports back until Claude stops asking.

1. Start `messages` with the user's query.
2. Call `client.messages.create` with both `messages` and `tools`.
3. On `tool_use`, run the tools. Append Claude's `content` as an assistant message first, then append the tool results as a user message.
4. Call the API again. On any other stop reason, return that response as final.

```python
def complete_tool_workflow(client, user_query, tools):
    messages = [{"role": "user", "content": user_query}]

    while True:
        response = client.messages.create(
            model="claude-opus-5-6",
            max_tokens=1024,
            messages=messages,
            tools=tools,
        )

        if response.stop_reason == "tool_use":
            tool_results = execute_tools(response.content)
            messages.append({"role": "assistant", "content": response.content})
            messages.append({"role": "user", "content": tool_results})
        else:
            return response
```

Here `execute_tools` stands for your own function that runs the calls and produces the results.

Before writing this, consider the SDK's tool runner. It executes tools automatically, takes care of the `tool_use` loop, result formatting and retries, and needs far less code for most use cases.

Async tools, whose calls can still be running when a response ends, are outside the reach of both options. The loop above exits at the first stop reason other than `tool_use`, possibly while a call is unfinished. The tool runner does not support async tools either. They need a loop built specifically for async tools.